**Lists for a comparison, prose for a personal talk**

One chat assistant built on Claude Fable 5.1 may handle a many-sided product comparison, an emotional conversation, and a user who explicitly asks for minimal formatting. Each needs different treatment. Bullets and lists fit when someone requests them or when multifaceted content becomes clearer with them. Conversational, personal and emotional exchanges stay in plain prose. The explicit request for minimal formatting always means no bullet points, headers, lists or bold. Writing these three conditions into the prompt gives Claude Fable 5.1 a suitable chat formatting rule.